# Code review: authentication notes in a nightly Claude Code job

The script under review runs Claude Code in non-interactive mode (`-p`) with an Anthropic credential profile, a saved login credential selected here through `ANTHROPIC_PROFILE`. An administrator provisioned this profile's credential.

```bash
export ANTHROPIC_PROFILE=nightly
# On any auth failure: rerun the job, then run /login with the same account.
claude -p "Summarize the open TODO comments"
```

**1. Rerunning does not renew the profile.** If the saved login expires and the profile has no refresh credential that Claude Code can use, the job gets `Anthropic profile login expired · Re-authenticate your Anthropic profile`. Claude Code halts each request locally and does not retry it.

**2. Name the right owner.** Because an administrator provisioned this credential, the comment should say to ask them for a new one.

**3. Treat suspension separately.** In `-p` mode, as in the Agent SDK, a suspended Claude account comes back with the structured error code `account_on_hold`. Repeating `/login` with the held account will not clear it.

**4. Add a diagnostic step.** Running `/status` in Claude Code confirms the active credential source and the profile name.

**5. Record the way out.** To stop using the profile, unset `ANTHROPIC_PROFILE` and authenticate another way, such as `/login` or `ANTHROPIC_API_KEY`. The expired-profile error occurs only when the active credential is a profile: one chosen with `ANTHROPIC_PROFILE`, one discovered as active in the Anthropic configuration directory, or one that Claude Code wrote during a sign-in without an API key. It never appears in sessions that use an API key, a bearer token such as `ANTHROPIC_AUTH_TOKEN`, or a third-party provider.